If tool runs are missing from the trace of a Managed Agents agent whose sandbox you host, waiting for the API to report them won't help, since the API didn't execute them. Check that the sandbox may send traffic to your OpenTelemetry Collector or observability platform. Check too that the process running the environment worker (Python, TypeScript, or Go) has the SDK installed, a tracer provider registered, an exporter set, and its options configured. That in-process configuration is Anthropic SDK tracing.